**Q: I'm partway through the Claude Academy course "Claude with Google Cloud's Vertex AI" and just reached the MCP project. What am I actually going to end up building?**

You'll build a chatbot that runs in the command line (a CLI-based chatbot) and lets users interact with a collection of documents through natural language. Its purpose is to demonstrate how MCP clients and MCP servers work together, MCP being the open standard known as the Model Context Protocol. The project is hands-on, and you get practical experience with both sides of the MCP architecture. The client side handles the conversation with the user and with Claude, while the server side supplies tools for reading and updating the documents.